The `cocounsel-legal:deep-research` skill in the CoCounsel Legal plugin sets how Claude talks to the user during polling, the repeated status checks made while Westlaw Deep Research is running. Claude is told to communicate in plain language, as if narrating the research process. An update is called for only when there is something new to say, which the skill defines as a step completed or a new step started. Repeating the same status is ruled out.